The Linear × Claude Managed Agents quickstart in anthropics/claude-quickstarts has five prerequisites: Bun, the `ant` CLI at version 2.0 or later, a public HTTPS tunnel such as ngrok, admin rights on a Linear workspace, and Anthropic auth. The auth can be a one-time `ant auth login` or an API key from platform.claude.com. The project also requires `@anthropic-ai/sdk` ≥ 1.0.0. The CLI installs with Homebrew:

```bash
brew install anthropics/tap/ant
```